"Give AI the context and goals it needs" is one part of AI Fluency for Scientists (beta), a Claude Academy course. Its premise is that AIs tend to give generic answers unless they have context about your work. It shows what an AI needs to know in order to be helpful, and how to make that context persist between sessions.